Ingrid, a freelance backend developer, connected Claude to one client's repository in a few minutes. For a second client she types the same command in Claude Code, gets a short notice, and lands back at the prompt with nothing installed. That client's git remote points to gitlab.com.

The behavior is expected. The Claude Code command `/install-github-app`, which performs quick setup of the Claude Code GitHub Action, works only with github.com repositories. When the repository's git remote is on gitlab.com or bitbucket.org, the command prints a notice and exits instead of starting setup, so running it again will not help. For this client Ingrid needs Claude Code GitLab CI/CD, which covers running Claude Code from GitLab pipelines. She keeps `/install-github-app` for clients whose code lives on github.com.